**Reference comparison: srt settings and the Windows ACEs they produce**

Anthropic Sandbox Runtime (srt) enforces filesystem isolation on Windows (alpha) with NTFS discretionary ACLs (access control lists). Sandboxed commands run as the `srt-sandbox` account, which has no inherent rights on the calling user's files. `initialize()` therefore adds explicit, inheriting ACEs (access control entries) and never rewrites or replaces a path's existing security descriptor. The entries are written for the sandbox account. On `allowWrite` roots they are also written for the sandbox group and for an identifier of the root's own.

| Setting | Result on disk |
|---|---|
| `filesystem.allowRead` | Inheriting `READ\|EXECUTE` ALLOW ACE |
| `filesystem.allowWrite` | Inheriting `MODIFY` ALLOW ACE (`READ\|WRITE\|EXECUTE\|DELETE`), with `FILE_DELETE_CHILD` withheld |
| `filesystem.denyRead`, `filesystem.denyWrite` | Inheriting DENY ACE on the target, plus an inheriting `FILE_DELETE_CHILD` DENY on its parent |
| `credentials.files` | The DENY of `denyRead`, for `mode: "deny"` and `mode: "mask"` alike |

The write grant lets the sandboxed process create, modify and delete files inside the working tree. Leaving `FILE_DELETE_CHILD` out of it is defense-in-depth for the deny stamps, and it is not a guard on the tree root.

The deny rows touch two objects, the target and its parent. The DENY on the parent works with the right withheld from the working-tree grant to stop the process from renaming or deleting a denied path via its parent directory.

The two credential modes produce the same entry because an ACL cannot redirect a read. A masked file is unreadable inside the Windows sandbox, as it is on macOS.